An administrator writing IAM policies for two callers of Claude Platform on AWS, one that signs requests with SigV4 (AWS Signature Version 4) and one that sends an API key, starts from a shared base. Each principal gets `sts:GetWebIdentityToken`, `sts:TagGetWebIdentityToken`, and `aws-external-anthropic:CreateInference` on the workspace. The key-based caller needs one more grant, the action that permits API key authentication: `aws-external-anthropic:CallWithBearerToken`.